**When does a hillclimb run actually end?**

*I assumed `/claude-api hillclimb` makes one pass of fixes on my Claude app and reports back. Wrong?*

It's a loop rather than a single pass. Hill-climbing means improving a Claude-powered app against a fixed eval by cycling through these actions:

1. Run the eval.
2. Read the failures.
3. Change something in the codebase.
4. Run the eval again.

The cycle repeats until one of two things happens: the score stops moving, or the budget runs out. How many rounds to run and when to stop are still your call, and the workflow asks you about them instead of assuming.